# Reference: how Claude in Academy applies to each kind of account

Whether someone can use Claude while learning in Claude Academy depends on the account they sign in with. For organization accounts, a Team and Enterprise setting named Claude in Academy governs it. The table shows how that setting behaves, including around December 10, 2026, the start of its default-on behavior.

| Situation | Outcome |
|---|---|
| Team or Enterprise organization with no choice made, outside the exceptions below | Turns on by default starting December 10, 2026, even if it appears off earlier |
| Owner or Primary Owner already chose on or off | The choice is kept |
| Organization using customer-managed encryption keys (CMEK) | Off until an Owner or Primary Owner turns it on |
| K-12 organization with FERPA protections | Off until an Owner or Primary Owner turns it on |
| Organization with a HIPAA-ready configuration | Not available |
| Organization running Claude through its own cloud provider | Not available |
| Personal Claude account | The setting doesn't apply |

"Off until turned on" differs from "not available." CMEK and FERPA-protected K-12 organizations are only excused from the automatic default, and their owners may still opt in. A HIPAA-ready organization has no such option: its toggle is locked and reads "Your organization's policy doesn't allow changing this setting." People in that organization keep the ability to sign in to Claude Academy and view courses.

Personal accounts sit outside the arrangement. Someone on Free, Pro, or Max needs no admin approval to use Claude in Claude Academy, and each question draws on that plan's usage.